Decide on a file's lifetime before uploading it to the Claude Files API, because an expiry can't be changed afterward. The clock runs from the moment of upload, and the lifetime is given as a whole number of seconds, no fewer than 3,600 and no more than 7,776,000 (1 hour to 90 days). Expiry does not guarantee deletion. In TypeScript, the parameter is `expires_in_seconds`, shown here at its maximum:

```typescript
const draft = await client.files.upload({
  file: await toFile(fs.createReadStream("draft.pdf"), undefined, {
    type: "application/pdf",
  }),
  expires_in_seconds: 7776000,
});
```